A developer is designing a service that summarizes each podcast episode as it is uploaded, and he is unsure which setup steps repeat per episode. With Claude Managed Agents, the agent (model, prompt and tools) is a persistent resource, not a per-run parameter. Its lifecycle is create once, run many, update in place. During setup he calls the SDK's `agents.create()` a single time and stores the resulting `agent_id` in config, an environment variable or a database. On every upload, the service calls `sessions.create()` and references that ID, in the pattern `sessions.create(agent={type:..., id: ID})`. The Python SDK's beta namespace also takes the ID directly:

```python
session = client.beta.sessions.create(
    agent=AGENT_ID,
    environment_id=ENVIRONMENT_ID,
)
```

When the summary style needs to change, he updates the existing agent instead of making another one.